**Server recommendations for MCP completion**

Completion in the Model Context Protocol (MCP) lets a server suggest values for prompt and resource template arguments, and the 2026-07-28 specification lists four things such a server SHOULD do. It should return suggestions sorted by relevance, implement fuzzy matching where appropriate, rate limit completion requests, and validate all inputs. Validating completion inputs and appropriate rate limiting also appear among the security requirements, where implementations MUST do them.